**Pagination limits of Asana task search**

`/workspaces/{workspace_gid}/tasks/search`, Asana's premium-only task search endpoint, has no offset pagination. It returns at most 100 results, and their order is unstable. For that reason the asana-api skill's reference, in the asana plugin of anthropics/claude-tag-plugins, says to page manually by sorting on `created_at` and adding `created_at.before`.

```
GET /workspaces/{workspace_gid}/tasks/search?sort_by=created_at&created_at.before=...
```